"Do I have to type in every meeting myself?" asks Tomás, a customer success lead. He uses the partner-built Common Room plugin for Claude, from the anthropics/knowledge-work-plugins repository, to get ready for the week's calls, and it keeps asking him for meeting details.

It asks because he skipped an optional setup step: connecting a calendar MCP server. With a calendar connected, the plugin looks up meetings automatically in two places, call prep (the `call-prep` skill) and weekly briefings (the `weekly-prep-brief` skill). Without one, both skills ask the user for the meeting details instead.

The calendar is not required for the plugin to work. The required connection is the Common Room MCP server, which must be connected and authenticated in Cowork settings. Tomás adds a calendar MCP server alongside it, and the two skills can then find his meetings themselves.